`method` is a field in the JSON that the doc-extract skill of the Claude for Healthcare plugin prints to stdout after extracting text from a document. It reports the extractor that actually produced the text. Four values are possible: `liteparse`, `pdftotext`, `rtf-to-text` and `passthrough`. The output shape lists them like this:

```json
{ "text": "...", "method": "liteparse | pdftotext | rtf-to-text | passthrough", "pages": 12 }
```